`{"type": "ephemeral"}` is an example of the cache control settings that a search result can carry in the Claude API. A search result is a `search_result` block, which holds a developer's text along with a source and title so that Claude can cite it. The block is valid without any cache settings. When they are wanted, they go in the optional object field named `cache_control`, which can be used next to the optional `citations` object:

```json
"citations": {"enabled": true},
"cache_control": {"type": "ephemeral"}
```